**Requirements for a `headersHelper` command**

A `headersHelper` command, which generates headers when Claude Code connects to a Model Context Protocol (MCP) server, must write a JSON object of string key-value pairs to stdout. Claude Code runs it in a shell and gives up on it after 10 seconds. The working directory is chosen according to where you configured the server, so reference the script by absolute path or place it on `PATH`. This entry uses an absolute path:

```json
"headersHelper": "/opt/bin/get-mcp-auth-headers.sh"
```